When an MCP (Model Context Protocol) client POSTs a request over Streamable HTTP and the server answers with an SSE stream, the server is allowed to put JSON-RPC requests and notifications on that stream before the final response. A connection between those messages and the originating client request used to be a recommendation, written as SHOULD. It became a requirement, written as MUST, through SEP-2260, a Final Standards Track proposal dated 2026-02-16. Protocol changes made after that proposal was finalized appear in the current specification and its changelog.